Certain identity providers insist that a redirect URI include a port, and the usual terminal login URI for a self-hosted Claude Managed Agents server, `http://127.0.0.1/callback`, has none. With such a provider, the registered URI names a fixed port, as `http://127.0.0.1:8123/callback` does with 8123. Every developer then supplies the same address and port when running `cma-server-admin login`, by adding `-listen 127.0.0.1:8123`.